**I've heard the Attio integration for Claude only exposes a slice of the CRM, maybe just contacts. Is that the case?**

That isn't how Attio's listing in the Claude marketplace describes it. The listing says you can "Access your entire CRM directly from Claude." Contacts are one part of that, and the listing names companies alongside them as things you can look up. It also says you can find decision makers and discover email addresses. A salesperson preparing to approach a company could, by that description, ask Claude to pull up the company in Attio, identify who makes decisions there, and get an email address for that person.